Changing the workspace, base URL or organization recorded on an existing named profile of the Anthropic CLI (`ant`) is a config edit. The matching keys are `workspace_id`, `base_url` and `organization_id`, and the command takes a key, a value and the profile's name:

```sh
ant profile set workspace_id wrkspc_01... --profile <name>
```

No new Claude API login profile ever results from `ant profile set`, so the name given must refer to one that is already there.